"Pragmatism over purity" is the Model Context Protocol (MCP) design principle of making practical tradeoffs in service of adoption and usability. When a "correct" design creates friction for implementers, MCP considers whether a "good enough" design better serves the ecosystem. The consequence is accepting some inconsistency, some historical accidents, and some decisions that might be made differently with hindsight.